**My parser looks for `input.action` and finds nothing**

*I expected an action field in each computer use call. What shape does `computer_toolset_20260801` send?*

There is no `action` field. On the Claude API, each call is a `tool_use` block with an `id`, the member tool (the action) as `name`, `"toolset_name": "computer"`, and an `input` holding only that member's parameters. This block scrolls down three wheel clicks:

```json
{
  "type": "tool_use",
  "id": "toolu_01Yc5h8UmZ2xNv4qA7bP9fRd",
  "name": "scroll",
  "toolset_name": "computer",
  "input": {
    "coordinate": [500, 400],
    "scroll_direction": "down",
    "scroll_amount": 3
  }
}
```

Other members follow the same pattern. A `key` call with `{"text": "Tab", "repeat": 4}` presses Tab four times, and a `zoom` call with `{"region": [100, 200, 400, 350]}` inspects that region at full resolution.